# Worked example: three edits to customer-owned storage

The Claude API's Google-managed data controls (beta) include `storage`, the customer-owned storage control, which assigns Cloud Storage buckets to regions for a user profile on Google Cloud's Agent Platform. Each body below is sent to `POST /v1/user_profiles/{user_profile_id}/providers/google/data_controls`. The bucket names and project number are placeholders.

**Edit 1: enable the control with two buckets.**

```json
{
  "storage": {
    "type": "enabled",
    "buckets": {
      "us": {"project_number": "123456789012", "bucket_name": "example-bucket-us"},
      "eu": {"project_number": "123456789012", "bucket_name": "example-bucket-eu"}
    }
  }
}
```

Each value is a `BetaGoogleManagedBucketReference` with two strings. `bucket_name` is the bucket's name in Cloud Storage, and `project_number` is the decimal number of the Google Cloud project that holds it. The two regions get different buckets because a bucket can serve only one region.

**Edit 2: drop the EU bucket.**

```json
{"storage": {"type": "enabled", "buckets": {"eu": null}}}
```

The type stays `enabled`, since that type also changes buckets while the control is on. The `null` removes the `eu` bucket. The `us` bucket survives because an omitted region keeps its bucket, and it satisfies the rule that an enabled control needs a bucket in at least one region.

**Edit 3: switch the control off.**

```json
{"storage": {"type": "disabled"}}
```

This body turns the control off and removes the buckets of all regions.

None of the three bodies includes `cmek`, the customer-managed encryption key control. The endpoint leaves an unmentioned control alone, so the profile's key settings are the same after the third edit as before the first. A single request may also carry `cmek` and `storage` together.